# Self-check quiz: running browser use actions

Each question concerns an executor, meaning the application code that runs calls from Claude's browser use tool (`browser_toolset_20260801`) in its own browser, here for `claude-opus-5-6`.

**1. One turn contains `left_click`, `type` and `key`. May the three run concurrently?**
No. Several member calls in one assistant turn form a batch action, and they run one after another in the order given. Later calls usually depend on earlier ones.

**2. The second of four calls fails. What do calls two, three and four receive?**
Call two gets `is_error: true` with a text description of the problem. Calls three and four are not run. Each gets `is_error: true` and the exact text `Not executed: an earlier action in this turn failed.`

**3. Why not attempt call three anyway?**
The model planned it while assuming that the earlier actions would work, and that assumption no longer holds.

**4. While streaming, an `input_json_delta` for `navigate` arrives with a full `url`. Is it time to navigate?**
Not yet. A member's `input` is delivered whole in a single delta, so seeing it complete is normal. Wait until the turn finishes, then start the batch.

**5. A click handler reads only `x` and `y` from `target`. What does it miss?**
Element references. A `target` can be a viewport coordinate, but it can also point to an element found by `read_page` or `find`, as in `{"type": "ref", "ref": "ref_3"}`. The handler has to accept both forms.